**Q: How do I archive a Claude Managed Agents agent from Java, and how do I read back when it was archived? Printing `archivedAt()` isn't giving me the bare value I expected.**

Archiving is one beta call in the Java SDK: pass the agent's ID to `client.beta().agents().archive(...)`. The object that comes back has an `archivedAt()` accessor, and the reason you aren't getting a bare value is that it returns an `Optional`. Unwrap it first, for example with `orElseThrow()`:

```java
var archived = client.beta().agents().archive(agent.id());
System.out.println("Archived at: " + archived.archivedAt().orElseThrow());
```

In that code `client` is your Anthropic client and `agent` is the agent being archived. The call takes just the ID, with no params builder.